**Bookkeeping app here. A user submits a transaction, and Claude picks one of our categories. The user did send something, so is that prompting?**

Submitting a transaction doesn't make it promptable. Claude Platform, which classifies offerings as promptable or non-promptable by what end customers can do, treats typical expense categorization as non-promptable, and the reason is "fixed output": the end customer submits a transaction and gets back a category from your own list.

One other typical offering shares that reason. With product descriptions, end customers browse a catalog and see descriptions written from your product data. If your app lets users do more than the typical version does, classify it by what they can actually do.